**How to Connect Claude to Bloomreach with Loomi Connect**

These steps cover setting up Loomi Connect, the Claude marketplace plugin for Bloomreach Marketing and Search accounts, and the points to check before asking Claude to act.

1. **Confirm the account.** You need a Bloomreach account that has Loomi Connect enabled.

2. **Add the plugin and sign in.** Choose "Add to Claude" on the Loomi Connect listing, then sign in with Bloomreach SSO (single sign-on). You do not have to provide separate API keys for Claude.

3. **Check your own permissions.** Access follows the IAM (identity and access management) permissions already attached to your Bloomreach user. Anything your user is not allowed to see or change is also out of reach for Claude.

4. **Learn the tool names.** Among the tools that Loomi Connect offers are `calculate_report`, `estimate_eql_cost`, `execute_analytics_eql`, `get_campaign_calendar`, `get_catalog_usages`, `get_cloud_organization_details` and `call_tool`.

5. **Review Search changes before requesting them.** Loomi Connect's write tools can create or update Search ranking rules and A/B experiments. Marketing campaigns and scenarios are saved as drafts, but Search merchandising writes take effect at once, changing the live search configuration that site visitors use. If your user has permission to make such changes, settle the exact change you want before asking Claude to write it.